A revoked token, an expired token, invalid credentials and a session that cannot be refreshed are all authentication problems in Claude Code. Revocation shows as `OAuth token revoked` or `Failed to authenticate: OAuth token revoked`. Expiry shows as `API Error: 401 OAuth` with `token has expired` after it. Invalid credentials produce `API Error: 401 Invalid authentication credentials`, and a failed refresh produces `Failed to authenticate: OAuth session expired and could not be refreshed`.